# Pre-migration checklist: cache behavior to confirm before choosing a Claude model

An agent that combines thinking, tools and prompt caching on the Claude Messages API can behave differently from one model to the next. Thinking blocks are the content Claude produces when thinking is on, and the agent passes them back in later requests. Work through these checks for each candidate model.

1. **Sort the user messages by content.** Messages holding only tool results leave the cache valid. Anything else from the user, such as a typed follow-up, leaves it valid only if the model keeps earlier thinking blocks.

2. **Look for the model in this list.** Earlier thinking stays in context and in the cached prefix by default, even after non-tool-result user content, on:
   - Claude Opus 4.5 and later Opus models
   - Claude Sonnet 4.6 and later Sonnet models
   - Claude Haiku 5.5
   - every Claude Fable and Claude Mythos model

3. **Plan for the loss if it is absent.** On other models, Claude Haiku 4.5 for example, a plain text message after a tool exchange strips all previous thinking blocks from context and invalidates the cache.

4. **Ask whether instructions or tools change mid-session.** A mid-conversation system message, `{"role": "system"}` appended to the conversation, makes such changes while the original prefix stays untouched. Only some models support it.

5. **Treat Claude Sonnet 5 as a split result.** It passes check 2, being later than Claude Sonnet 4.6, but mid-conversation system messages are unavailable on it. The choices are to migrate to a supporting model, or to edit the system prompt or tools and invalidate the cache from that level on.